A continuous, real-time inventory that includes every sanctioned agent and every shadow agent, with their dependencies, tools and data connections mapped, is offered as the answer to a visibility blindspot around AI agents. The offer appears in the Claude Marketplace listing of Cyera, the AI Security Platform, and it is Cyera's own description of the capability.